Two clusters back a homework-grading product built on self-hosted Claude Managed Agents: a new one with only the server installed, and an older one that already runs sessions. The developer has edited `cma-values.yaml` to `egress.mode: closed`, which blocks internet access from sandbox pods, and needs to apply it to both.

For the new cluster, it is a first install, so the sandboxes chart goes in the usual way with the edited file:

```bash
helm install cma kubernetes/chart --namespace cma -f cma-values.yaml --wait
```

The older Kubernetes install takes more care, because the change permanently deletes the `/workspace` files of all sessions. Wait for running sessions to end and copy out what you need. Next, remove the sandboxes of earlier sessions, using the step of that name from the egress gateway's install procedure. Then upgrade:

```bash
helm upgrade cma kubernetes/chart --namespace cma -f cma-values.yaml --wait
```